**Will the Agent SDK pop up a browser login for an OAuth-protected MCP server?**

*I figured that since MCP supports OAuth, my agent would just open a sign-in page the first time it hits the server. Nothing opens. Did I miss a setting?*

You didn't miss a setting. The Model Context Protocol (MCP), the open standard for connecting agents to external tools, does support OAuth 2.1 for authorization in its specification. The Claude Agent SDK, however, doesn't open a browser and doesn't run an interactive OAuth flow for MCP servers. To supply credentials, complete the OAuth flow inside your own application and then put the resulting access token in the server's `headers` when you configure the server.